**New to Managed Agents here. If the session terminates while my list of open workflow runs isn't empty, should I keep listening until it empties?**

Leave the loop. A client following dynamic workflow runs in Claude Managed Agents (beta) has two exits. One is `session.status_idle` with stop reason `end_turn` and no open run. The other is `session.status_terminated`, which is unconditional and ignores whatever your set of open run IDs holds. In Python:

```python
for event in stream:
    match event.type:
        case "session.status_terminated":
            break
```

In TypeScript, the matching case uses `break loop;` on a labeled loop. Waiting for `end_turn` is the wrong plan here: when a run ends because the session was archived or terminated, the agent gets no ending notice and takes no turn, and `session.status_terminated` follows instead.